An operations analyst at a property management firm, Dmitri, notices that a note in an agent's memory store on Amazon Bedrock has changed. He needs to tell whether the change came through a memory tool or whether someone's script called the API directly.

`BetaManagedAgentsBedrockMemoryActor`, the type in the beta Managed Agents API on Amazon Bedrock that records who wrote a memory version, separates these two cases. A write made through a memory tool is recorded as a `session_actor`. A write made through the API is recorded as the caller, and it carries the same fields that `created_by` has on a memory store.

So Dmitri looks at the version's writer. If it is a `session_actor`, the write went through a memory tool. If it has the fields he knows from a store's `created_by`, it identifies the caller who made the API request.